Every question that a board-game rules bot answers goes out with the same rulebook attached. The developer's code reads the file from disk, encodes it and packs it into each request, and she wants to send it to Anthropic as a file and point to it afterward.

The Files API on Claude Platform does that. It launched in beta on May 22, 2025, and let developers upload files and then reference them elsewhere. The launch named two places where an uploaded file could be referenced: the Messages API, which is the interface for conversing with Claude, and the code execution tool, which at that time let Claude run Python code in a sandbox.

For the rules bot, the work becomes two steps: upload the rulebook through the Files API, then reference the uploaded file in the Messages API requests that carry players' questions.